**How to Try the Porkbun MCP Server in Stages**

The official Porkbun MCP server, available as the Porkbun plugin in the Claude marketplace, turns the Porkbun v3 API into native tools for AI agents. Its listing describes it as "Built for autonomous use". The features behind that description can be taken up one at a time, moving from no credentials to a key with limited reach.

1. **Begin without a key.** The server's documentation-search tools and mock tools need no credentials, so an agent can use them before any API key exists.

2. **Rehearse with a sandbox key.** You can mint a sandbox key, which is free and isolated. It lets you run through the full domain lifecycle with no money spent and no real registry touched.

3. **Limit what the agent's key can reach.** An allowlist names what is permitted. The server supports domain and IP allowlists set per key, and these let you scope a key to exactly what an agent should touch.

4. **Know how retries behave.** Write tools, the ones that make changes, attach an `Idempotency-Key`. An idempotent request has the same effect whether it is sent once or repeated, and the listing says that because of this key retries never double-charge.

Steps 1 and 2 concern practice before real work. Steps 3 and 4 concern the reach of an agent's key and the handling of a repeated write.